Members of a neighborhood association paste an invite link into the group's website to join the monthly video meeting. The developer, Tomás, cuts the passcode out of the link as raw text, and some joins are rejected even though the passcode looks correct.

The Zoom Meeting SDK for Web calls this "Wrong meeting password" (Error 3004). The troubleshooting guide in the Zoom plugin for Claude lists three causes: space or encoding issues in the password, a password that was changed after it was obtained, and using the URL-encoded password directly. The guide's suggested solution parses the invite link and reads its `pwd` parameter:

```javascript
// Extract password correctly from invite link
const url = new URL(inviteLink);
const password = url.searchParams.get('pwd');
```

Tomás replaces his text slicing with these two lines. If the error persists, a password changed since the link was shared remains a possible cause.